**Which Go method and beta flag enable the advisor tool?**

*Experienced with the Go SDK, first time with the advisor tool. Which client method, params type and beta constant?*

The advisor tool is a beta, server-side tool on the Claude API that attaches an advisor model to your request's top-level executor model. Call `client.Beta.Messages.New`, pass `anthropic.BetaMessageNewParams`, and list `anthropic.AnthropicBetaAdvisorTool2026_03_01` in `Betas`:

```go
response, err := client.Beta.Messages.New(ctx, anthropic.BetaMessageNewParams{
    Model:     "claude-sonnet-5-6", // executor
    MaxTokens: 4096,
    Tools: []anthropic.BetaToolUnionParam{
        {OfAdvisorTool20260301: &anthropic.BetaAdvisorTool20260301Param{
            Model: "claude-opus-5-6", // advisor
        }},
    },
    Messages: []anthropic.BetaMessageParam{ /* ... */ },
    Betas:    []anthropic.AnthropicBeta{anthropic.AnthropicBetaAdvisorTool2026_03_01},
})
```

Note the two spellings of the date: the beta constant ends in `2026_03_01`, while the tool's names use `20260301`. Fill `Messages` with your conversation.